Polling a Claude message batch requires its identifier and its status, and fetching results requires the identifier again. A C# program first gets both values from the batch object handed back at submission, as the properties `ID` and `ProcessingStatus`. With the Anthropic C# SDK, that object comes from awaiting `client.Messages.Batches.Create`, whose argument is a `BatchCreateParams`.

```csharp
// batchParams is a BatchCreateParams with its Requests filled in
var batch = await client.Messages.Batches.Create(batchParams);

while (batch.ProcessingStatus != "ended")
{
    await Task.Delay(TimeSpan.FromSeconds(60));
    batch = await client.Messages.Batches.Retrieve(batch.ID);
}
```